A stolen credential should not, by itself, open production systems or sensitive internal tools. To get that outcome, access is limited to managed employee devices whose hardware identity is attested, combined with two-factor authentication that resists phishing, namely passkeys or FIDO2. Hardware identity should underpin even the calls that one production service makes to another. Anthropic sums this up as tying access to verified hardware rather than credentials, in "Preparing your security program for AI-accelerated offense."